Can a run be kicked off in one call, with nothing prepared? A developer on a wedding planning app hopes so, since her button handler is supposed to be short.

Starting a Claude Managed Agents session in Go is one call, but two objects must exist first: an agent, which holds the model, system prompt and tools, and an environment, created with `client.Beta.Environments.New`. With both in hand, the handler does this:

```go
session, err := client.Beta.Sessions.New(ctx, anthropic.BetaSessionNewParams{
    Agent: anthropic.BetaSessionNewParamsAgentUnion{
        OfBetaManagedAgentsAgent: &anthropic.BetaManagedAgentsAgentParams{
            ID:      agent.ID,
            Version: anthropic.Int(agent.Version),
        },
    },
    EnvironmentID: environment.ID,
    Title:         anthropic.String("Quickstart session"),
    AsyncTools: anthropic.BetaManagedAgentsSessionAsyncToolsParamsUnion{
        OfEnabled: &anthropic.BetaManagedAgentsSessionAsyncToolsEnabledParams{},
    },
})
```

Creating the agent belongs in setup, not in the handler. In Go SDK 2.16.0 and earlier, the agent field is spelled `OfBetaManagedAgentsAgents`.